**If the API rejected my advisor pairing I'd see an error, wouldn't I? There's no error, yet no advisor calls, and switching with `/advisor` changed nothing.**

You wouldn't see one. When the API refuses the pairing of an advisor that Claude Code attached, Claude Code resends that request without the advisor. The conversation carries on with no error and no advisor calls. (The advisor is the deprecated feature that lets Claude consult a second model.)

That would also explain the failed switch. After such a refusal, a different advisor picked with `/advisor` takes effect after `/clear` or `/compact`, and in new sessions. To apply it in the current session:

```
/advisor opus
/compact
```